**`Anthropic\Foundry\Client`**

`Anthropic\Foundry\Client` is the class in the Anthropic PHP SDK that serves Claude on Microsoft Foundry. You create an instance with the static method `::withCredentials()`, written in full as `Anthropic\Foundry\Client::withCredentials()`. The SDK has a static method of the same name on `Anthropic\Bedrock\Client`, but that class targets Amazon Bedrock's `bedrock-runtime`, so the namespace decides which platform is addressed.